# Line by line: the Python request that attaches an EFS bucket

Each argument below has a job. The call uses the Admin API through the Python SDK to attach an activated Google Cloud Storage bucket to a workspace under Enterprise Frontier Safeguards (EFS, in beta), and it routes both kinds of EFS data to that bucket.

```python
client = anthropic.Anthropic()

bucket = {
    "type": "external",
    "external_storage_id": "estrg_01SDCCSbTxrXDpWc1phhtcfK",
}

workspace = client.beta.organization.workspaces.update(
    "wrkspc_01AbCdEfGhJkLmNpQrStUvWx",
    inference_data_privacy={
        "safeguards_storage": bucket,
        "transcripts_storage": bucket,
        "human_review": {"type": "disabled"},
    },
    betas=["efs-2026-10-01"],
)

privacy = workspace.inference_data_privacy
if privacy and privacy.safeguards_storage:
    print(privacy.safeguards_storage.type)
```

- **`workspaces.update`** sends `POST /v1/organizations/workspaces/{workspace_id}`, and `betas` carries `efs-2026-10-01`.
- **`external_storage_id`** names the External Storage, which is Anthropic's record of your bucket.
- **`safeguards_storage`** is the setting that the Claude Console labels **Sealed Safety Data storage**.
- **`transcripts_storage`** corresponds to **Safety Case and Transcript storage**. Transcripts and Safety Cases are unsealed, so your team can read them. Sending them to the same bucket takes type `external` and the same `id` in this one request.
- **`human_review`** has to be explicit, because attaching a bucket through the API doesn't switch off Anthropic Human Review by itself. EFS always runs with that review off, and your team reviews Safety Cases instead.
- **The `if` check** confirms that both objects are set before the code reads `type`.

Success moves the External Storage's status to `active`. That status is not a signal to start real traffic: the attach takes effect with a delay, so send test requests and confirm that objects show up in the bucket first.